**How updates arrive and access ends for shared items**

Recipients of a shared skill or plugin on Claude Team and Enterprise plans get the latest saved version automatically, the next time they use the item. Their access can end in two ways. Leaving the organization removes it automatically, and it can also be withdrawn deliberately at any moment. Saving new versions and revoking access are both actions of the item's owner.